After a merger, a food manufacturer renames two departments, adds one and closes another. An internal-tools developer has to make the team structure in the company's Claude Enterprise (claude.ai) organization match the new chart, and wants it scripted so it can be repeated.

Groups in the Admin API, which exist only for Claude Enterprise, support each change:

```text
GET    /v1/organizations/rbac_groups                  list
POST   /v1/organizations/rbac_groups                  create
GET    /v1/organizations/rbac_groups/{rbac_group_id}  read
POST   /v1/organizations/rbac_groups/{rbac_group_id}  rename
DELETE /v1/organizations/rbac_groups/{rbac_group_id}  delete
```

Renaming is a `POST` to the existing group's ID, so there is no need to delete and recreate it. Reading groups also shows the custom roles attached to each one, which she can review before deleting the closed department. Those attachments are changed only in claude.ai organization settings. Her Enterprise Admin API key needs `read:rbac_groups` for reads and `write:rbac_groups` for changes.